Mintlify is a knowledge platform that companies use to create documentation and internal knowledge and to share it with three audiences: customers, internal teams, and AI agents. It appears on the Claude Marketplace (claude.com/marketplace) under the description "Self-Updating Documentation Platform" and is marked as powered by Claude. The listing sums up the product's aim this way: "Give customers and their AI agents accurate answers from documentation that updates itself."